Chiara is tuning the prompt for a travel-booking agent that controls a browser. She drafted an instruction telling Claude to "read the JSON field `tabs[0].url`" from the browser report her code returns after each action, and she wonders whether that wording makes sense.

It doesn't match how the Claude Messages API works. Her report is a `browser_state` block, which goes in `tool_result` content after a browser toolset member call and describes the open tabs, the active tab and any side effects.

```json
{"type": "browser_state", "tabs": [{"tab_id": "main", "title": "Flights", "url": "https://example.com/flights", "active": true}]}
```

The server renders the model-visible text from this block, and the model never sees the block's raw fields. Chiara's job is to fill in the structured fields accurately; her prompt should refer to the tabs and pages themselves rather than to JSON paths inside the block.